**Q: What's the request for archiving a workspace when we use the Anthropic managed offering on Google Cloud, and how do I authenticate?**

For Google Cloud (Anthropic managed), send the beta Archive Workspace POST to `claude.googleapis.com` and use a gcloud access token as the bearer token:

```bash
curl https://claude.googleapis.com/v1/projects/$ANTHROPIC_GOOGLE_CLOUD_PROJECT/locations/global/claudeOrganization/invoke/v1/organizations/workspaces/$WORKSPACE_ID/archive \
    -X POST \
    -H 'Content-Length: 0' \
    -H 'anthropic-version: 2026-10-21' \
    -H "Authorization: Bearer $(gcloud auth application-default print-access-token)"
```

The URL includes your project in `$ANTHROPIC_GOOGLE_CLOUD_PROJECT` and the location `global`. After `claudeOrganization/invoke` comes the regular Claude API path, `/v1/organizations/workspaces/$WORKSPACE_ID/archive`. The request carries no body, and the token is produced by `gcloud auth application-default print-access-token`.